**One example per question type in an "ask anything" agent prompt**

"Give an example for each question type" is a prompting technique for building an internal "ask anything" agent in Claude Cowork. The prompt includes three sample questions that together cover what engineers actually ask:

- A how-to: "how do I get a staging API key"
- An ownership lookup: "what owns the orders table"
- A metric why: "why did deploys slow down last month"